**Our Claude Tag deployment uses a self-hosted runner pool. Since that's our hardware, those count as "local" sessions in the Compliance API, right?**

No, they come from the remote family. The Compliance API for Claude Enterprise splits sessions across two paths:

```
/v1/compliance/apps/sessions/local
/v1/compliance/apps/sessions/remote
```

The local endpoints return sessions that run on users' machines. The remote endpoints return sessions that run in the cloud in Anthropic-managed environments, plus two additions: Claude Tag sessions on a self-hosted runner pool, and sessions in the new projects experience, wherever those run. Query the remote path for your Claude Tag sessions, and keep in mind that coverage of both Claude Tag and the new projects experience is in beta.